**The Word policy document in Claude Academy's AI policy example**

The Word document is the main policy framework that Claude produces in Claude Academy's "Generate an AI policy" example. It contains an executive summary and sections on Governance Framework, Data Privacy & Protection, Appropriate Use Cases, Staff Guidelines, Ethical Standards and Implementation Plans. Appendices supply templates and forms. The formatting, with a professional color palette and clear hierarchy, suits a board presentation, though legal counsel should review the policy before adoption.